**Tracking down wrong totals in a payroll helper**

A payroll helper sometimes gives the wrong overtime total. Its developer cannot tell whether the timesheet tool returned bad data, whether Claude's script went astray, or whether state from an earlier request was missing.

The helper relies on programmatic tool calling on the Claude API: Claude writes Python that calls the developer's tools in a code execution container (`code_execution_20260120` or later). Three debugging habits help separate these causes:

1. Log every tool call and every result, so that the flow can be traced step by step.
2. Monitor container IDs, to make sure that related requests are reusing the container as intended.
3. Test each tool independently before enabling programmatic calling for it.

Here the developer would run the timesheet tool alone with known inputs, then compare the logged calls and container IDs of a failing conversation.